A car-rental pricing tool lets a fleet analyst abort a repricing job, and the code then simply drops any pending tool requests. The session seems stuck afterward. The job is a workflow run on Claude Managed Agents (beta), a dynamic workflow that the agent started and whose threads call the tool's rate-update function.

Sending `user.interrupt` doesn't clear those requests. A run thread's tool call might still be waiting on the client, and every one needs an answer. How to cancel depends on the kind of call:

- A call that asks for confirmation is cancelled by denying it.
- A custom tool call that is allowed is cancelled by sending a result with `is_error` set to `true` and a text in `content` giving the reason, such as "Cancelled by the analyst."

The abort handler should walk through the waiting calls and answer each.